To inspect a flagged Claude plugin, a developer at a mapping company clones what she believes is the right repository and hopes it matches what staff are running.

The Plugins API returns the served version's files directly, as an archive:

```
GET /v1/organizations/plugins/{plugin_id}/versions/{served_version_id}/content
```

The value of `served_version_id` is on the plugin object and names the version members are served.

A version's files never change, so a review stays tied to its version ID. Record each reviewed ID together with its `content_scan`, the scan result at that time. On later runs, skip a version already reviewed unless its `content_scan` has changed since the review.

The download uses an Enterprise Admin API key, and `GET` endpoints accept the `read:plugins` scope. The Plugins API is restricted to Claude Enterprise organizations and is not available to Claude Console organizations or those with HIPAA readiness enabled.